**Scope of the Zoom Video SDK command channel**

The command channel of the Zoom Video SDK is session-scoped. It lets participants exchange custom data, such as application signaling or control messages, but only with others in the same session. It does not span different sessions. The Linux command-channel example in the Zoom plugin (anthropics/knowledge-work-plugins) marks this as important and lists the channel's scope in its limits table as "Same session only".